Installing Claude Code plugins for a GitHub Actions run takes a list of plugin names, one per line, in the `plugins` input. Marketplaces are installed in a similar way, with one Git URL per line in `plugin_marketplaces`. The Claude Code Base Action (`anthropics/claude-code-base-action`) provides both of these newline-separated inputs, and neither is required.